# How to set and share a gallery video order with the Zoom Meeting SDK for Windows

These steps follow the advanced video guide for the Windows Meeting SDK in the Zoom plugin, a partner-built Claude plugin in the anthropics/knowledge-work-plugins repository. Gallery order is set in batches through `ISetVideoOrderHelper`, a Windows-only helper obtained from the meeting's `IMeetingVideoController` (`videoCtrl` below).

**1. Confirm the role.** Setting the video order for all participants is limited to the host or a co-host.

**2. Begin a transaction, add users, then commit.** `SetVideoOrderTransactionBegin()` has to come before any user is added.

```cpp
#if defined(WIN32)
ISetVideoOrderHelper* orderHelper = videoCtrl->GetSetVideoOrderHelper();
if (!orderHelper) return;
SDKError err = orderHelper->SetVideoOrderTransactionBegin();
if (err != SDKERR_SUCCESS) return;
orderHelper->AddVideoToOrder(hostUserId, 0);
orderHelper->AddVideoToOrder(presenter1Id, 1);
err = orderHelper->SetVideoOrderTransactionCommit();
#endif
```

The guide caps the order at 49 users. Give every user a distinct position, because when several users share one position only the last assignment takes effect.

**3. Make participants follow the host's order.** That is the job of `EnableFollowHostVideoOrder()`. The example tests for support first and reads the state afterward:

```cpp
if (videoCtrl->IsSupportFollowHostVideoOrder()) {
    videoCtrl->EnableFollowHostVideoOrder(true);
    bool isFollowing = videoCtrl->IsFollowHostVideoOrderOn();
}
```

**4. Read the order back.** `GetVideoOrderList()` hands over the current order as an `IList<unsigned int>*` of user IDs. Check the pointer for null before walking it.

```cpp
IList<unsigned int>* orderList = videoCtrl->GetVideoOrderList();
if (orderList) {
    for (int i = 0; i < orderList->GetCount(); i++) {
        unsigned int userId = orderList->GetItem(i);
    }
}
```